Preparing a conference talk on Model Context Protocol (MCP) security, Beatriz wants to credit the people who run the community's security group and to know who posts its meeting agendas.

The MCP Security Interest Group, the first stop for MCP-specific security topics, has two facilitators: Den Delimarsky (GitHub [@localden](https://github.com/localden)) and Paul Carleton (GitHub [@pcarleton](https://github.com/pcarleton)). Both are with Anthropic, and both hold the group's initial term. The facilitators post a call for agenda in the `#security-ig` channel on the MCP Contributors Discord ahead of each monthly call, and they champion the discussion item "SDK vulnerability disclosure", which is in progress. Beatriz can join that channel, since it is open to anyone, and add a topic of her own to the agenda.